Not every new memory store in Claude Managed Agents comes from your own code. An Anthropic-operated process can clone one of your stores, and the clone is announced by the same webhook type as a store you made yourself: `memory_store.created`. A handler should accept that event even when it matches no request your application sent. Archival works once per store in webhook terms. The first archive fires `memory_store.archived`, and repeating the operation on the archived store produces no event.